Ten component types, spread over four groups, are cataloged for Zoom Team Chat message cards in the partner-built Zoom plugin of Anthropic's knowledge-work-plugins repository. Showing an image calls for the media group, which contains `attachments`. Arranging content falls to the layout group of `section`, `fields` and `divider`. Collecting a click, a choice or typed input uses the interactive group: `actions`, `dropdown` and `form_field`. Displaying words relies on the text group, made up of `message`, `header` and `styled_text`. This grouping comes from the plugin's Message Card Components Reference.